Payments made by autonomous agents can be checked at two stages, once before execution and again afterward through independent verification of the evidence. The Claude marketplace on claude.com carries a listing built around those two stages: OnChainDiligence, which the listing calls "independent evidence and reconciliation infrastructure for autonomous-agent payments." An "Add to Claude" option appears on its page.